**Editing a Claude Code plugin without bumping its version**

To change a marketplace plugin's files and see the result after `/reload-plugins` or in a new session, with the version string left alone, add the marketplace from a local path and list the plugin in it by a relative path. Claude Code loads such a plugin in place from the marketplace folder. The source directory is also the location given to its hooks and its MCP and LSP servers, through the `CLAUDE_PLUGIN_ROOT` variable.